One concept per notebook is the rule for scope when contributing to anthropics/claude-cookbooks. A submitted notebook is also expected to execute from its first cell to its last without errors, to handle errors, and to keep token use in its example API calls minimal. Explanations and comments should be clear, and markdown cells should carry the expected outputs. The Claude Cookbooks CONTRIBUTING.md sets these out under "Keep notebooks focused" and "Test your notebooks."